A `UrlImageSource` makes an image block in the Claude API C# SDK refer to a web address. The address is a string assigned to its `Url` property, and the source object is then set as `Source` on an `ImageBlockParam`, the block type for images.

```csharp
new ImageBlockParam { Source = new UrlImageSource { Url = "https://example.com/chart.jpg" } }
```

This block is one entry in the `List<ContentBlockParam>` given to a user message's `Content`.